**On-call runbook: reading the context dashboard for a Claude Opus 4.5 agent**

This runbook covers an agent that calls Claude Opus 4.5 through the Claude API with thinking and prompt caching enabled. The context window is the text the model can reference for a response, including that response.

**Panel 1: input per request.** The data comes from `usage`, the field in each response that reports what the request consumed. The panel must add `input_tokens`, `cache_read_input_tokens` and `cache_creation_input_tokens`. Caching divides the input among these three, and none is exempt from the window.

**Panel 2: thinking volume.** Thinking tokens come out of the `max_tokens` amount. They count toward the context window limit and toward rate limits, so include them when you investigate either one. On any request that uses adaptive thinking, uneven values are expected, because Claude decides its thinking allocation dynamically and usage differs from one request to the next.

**Panel 3: input growth across turns.** Expect input to include more than user messages and text responses. Claude Opus 4.5 keeps previous turns' thinking blocks by default. Each block is charged once as output when generated, then appears in the input of later requests, where it uses window space and is billed as input tokens.

**When a session trends toward the limit.** Every growing conversation gets there eventually. For long-running conversations and agentic workflows on the API, server-side compaction is the primary context management strategy, so confirm first whether the agent uses it. The rolling "first in, first out" handling that teammates may know is something chat interfaces such as claude.ai can do.